For a dog-training app written in Python, the chat must recall each owner's earlier remarks, so the full history goes out with every message. The developer is about to write a loop that tags messages for reuse.

The loop is unnecessary. Automatic prompt caching takes one `cache_control` argument on the Claude Messages API call, and the system caches everything through the last cacheable block:

```python
client = anthropic.Anthropic()

response = client.messages.create(
    model="claude-opus-5-6",
    max_tokens=1024,
    cache_control={"type": "ephemeral"},
    system="You are a helpful assistant that remembers our conversation.",
    messages=[
        {"role": "user", "content": "My dog Pip is a beagle."},
        {"role": "assistant", "content": "Got it! What are you working on with Pip?"},
        {"role": "user", "content": "Which breed did I mention?"},
    ],
)
print(response.usage.model_dump_json())
```

The messages stay plain, with no markers, and the last line prints the response's usage. Minimum token thresholds apply. Amazon Bedrock (`bedrock-runtime`) returns a 400 error for the top-level field and needs explicit breakpoints instead.